The `Authorization` header authenticates the Claude API reference's example call to the Compliance API's generated-file download endpoint, `GET /v1/compliance/apps/chats/generated-files/{claude_gen_file_id}/content`. It carries a bearer token read from the shell variable `ANTHROPIC_COMPLIANCE_API_KEY`. Alongside it, the example sends `anthropic-version` with the value `2026-10-21`. As curl options, the two headers are:

```bash
-H 'anthropic-version: 2026-10-21' \
-H "Authorization: Bearer $ANTHROPIC_COMPLIANCE_API_KEY"
```